**Will the Claude API reject a browser use request because the tool falls outside HIPAA readiness? I'm wondering whether I can rely on an error to tell me.**

You can't rely on one. The browser use tool, which lets Claude operate webpages in a browser your application runs, is not HIPAA eligible and is not covered under HIPAA readiness. Even so, requests that include the tool are not blocked.

A successful response to a Messages API request carrying `browser_toolset_20260801` therefore says nothing about HIPAA coverage: the call can complete while remaining uncovered. Zero data retention is a separate status. The tool is eligible for it, with restrictions for Covered Models, but that eligibility doesn't make it HIPAA eligible.